A freelance developer on the Pro plan has been burned by surprise compute invoices from hosting providers. He likes the idea of Claude fixing his clients' code on a remote machine, but he wants to know whether that machine will show up as a new line on his bill.

With Claude Code cloud sessions, it will not. A cloud session runs Claude Code on a cloud virtual machine, and that VM carries no separate charge. What a session does consume is plan usage: each one counts toward the plan's usage limits alongside the rest of his Claude and Claude Code usage. If he starts several sessions from claude.ai/code in one afternoon, every one of them counts toward those limits. Cloud sessions are also offered on Max, Ultra, and Team plans, and for Enterprise seats that include Claude Code.